**Choosing a replica count after a gateway load test**

Before settling on how many Claude apps gateway replicas to run, check the number with a small pilot that calls the real provider. The CPU per request measured in a provider-free test understates production, since no model request leaves the gateway and the work of encrypting traffic to the provider is absent. The gap is much wider when the gateway runs a Claude Code version earlier than v2.1.283. This caveat applies to results gathered with the `load_test_mode` block in `gateway.yaml`.